A city's pothole-and-graffiti hotline gets text reports all day, and each must reach the right department almost immediately. The contractor's keyword rules misfile too many, yet the budget per message is tiny.

Claude Haiku 5.5, ID `claude-haiku-5-5` on the Claude API, is meant for this: high-volume, latency-sensitive tasks such as routing, classification and extraction. Within Anthropic's current lineup it is rated Fastest, and it has the lowest price, starting from $0.10 per million input tokens and from $0.50 per million output tokens. One request can pick the department and pull out the street address.

"Fastest" is a ranking against the other current Claude models, not a promised response time. Actual latency depends on prompt length, output length and thinking effort, so the contractor keeps the prompt and the reply short and measures real requests.